A host blocked in a workspace's Claude Tag Bundle can still be reachable from a channel whose own Bundle allows it. Keeping that host blocked everywhere therefore means reviewing each Bundle. A block entry is favored only among matches at one level; across levels, channel Bundles outrank workspace Bundles. This ranking of matching domain entries and credentials is called the order of precedence. Domain entries, the host rules in a Bundle, are managed with the beta Claude Tag API, open only to Claude Enterprise organizations.